One active meeting session at a time is what a single client instance of the Zoom Meeting SDK is designed around in most SDK/client integrations. That limit matters to anyone hoping to attend two meeting rooms simultaneously through one instance. The claim comes from the partner-built Zoom plugin for Claude, whose meeting-sdk skill lists it under the heading "Core Constraint" on the page "Multiple Meetings and Multiple Instances".